Missing the quality bar narrowly is different from missing it clearly. When a single change to a Claude API workload falls below the bar by more than the noise, a measured latency search rules it out. The same happens when it breaks the limit on the second wait (a latency measure held alongside the chosen one) by more than the noise, or when its own target gets measurably worse. The search labels any such change "dropped".